**Describing a repository mount in Java for Managed Agents**

Three values describe a GitHub repository mount in Claude Managed Agents: the repository's address, the directory where it appears in the session, and a token for GitHub. Java code sets them with the builder methods `.url(...)`, `.mountPath(...)` and `.authorizationToken(...)`, in calls such as `.url("https://github.com/org/repo")`, `.mountPath("/workspace/repo")` and `.authorizationToken("ghp_your_github_token")`. The builder that offers these methods comes from a class in the SDK's beta models, imported like this:

```java
import com.anthropic.models.beta.sessions.BetaManagedAgentsGitHubRepositoryResourceParams;
```